A game studio's tools programmer starts an agent server on her desktop and sends the machine's office IP address to a teammate, who can't connect. From her own terminal, everything answers.

This is the default behavior of the Docker Compose stack for self-hosted Claude Managed Agents, a development setup that runs on one machine. It serves plain HTTP and publishes port 8400 only on the Docker host's loopback address, `127.0.0.1`. The address to use on that host is `http://127.0.0.1:8400`.

One exception matters if she counts on the port being private. Under some Docker Engine releases before 28.3.3, machines on the host's local network can reach port 8400 too. She should check which release her desktop runs; the stack calls for the latest version of Docker Engine.